**Checking two settings before adopting message threads**

Before a team rewrites its agent to send only new messages per turn, two organization settings deserve a look: HIPAA readiness and Inference hooks. With either one active, message threads (beta) on the Claude Messages API are unsupported, and requests should carry the entire conversation with no `thread` parameter. A rejection for these reasons identifies them in `error.details.unsupported` as `hipaa` and `inference_hooks` respectively, when that field is present.